**Why bother splitting a job into several Claude calls? What do I get for the extra plumbing?**

Generally, you get higher accuracy. When you build a workflow, meaning a predefined series of calls to Claude in which a large task has been divided into smaller and more specific subtasks, Claude can put its focus on a single subtask at a time.

Imagine an article that needs an outline, a draft, and an edit for tone. In a workflow, one call produces the outline, the next writes from it, and the third edits. Claude deals with one of those jobs per call. The improvement is a general tendency and not a guarantee for every task, but you can check it, since workflows are also far easier to evaluate step by step.